**Account managed by AWS** is an indicator in the bottom-left of the Claude Console sidebar. It appears when you have signed in to the Claude Console through the AWS Console. In that state, the Claude Console is scoped to your Claude Platform on AWS organization, the Anthropic organization that was provisioned for your AWS account at sign-up.